**Q: My export from the TRES Finance plugin just says "EVM" next to a bunch of addresses. Why doesn't it tell me Ethereum or Polygon or whatever chain it really is?**

The address alone cannot show that. TRES's `accountTxsSummary` API returns no network field, so the `tres-export-3rd-party-contacts` skill infers the network from the address format, and it treats this as a best-effort heuristic.

An address that starts with `0x` and is 42 characters of hex gets the label "EVM". The label is intentionally broad, because such an address could be on Ethereum, Polygon, Arbitrum, Base, Avalanche, BSC or any other EVM-compatible chain. Addresses that fit none of the skill's patterns are marked "Unknown".